Consider two Claude Platform organizations that both keep their data on Anthropic-managed storage and both have Enterprise Data Controls. The first encrypts with its own customer-managed key and leaves the review setting alone. The second keeps the Anthropic-managed key but turns off Anthropic Human Review. They have picked different options, yet each has made a change that can turn on the same thing, because either Enterprise Data Controls option is able to do so. That thing is called Access Transparency.